**Blocked Teams chats for the Claude connector, but it still reads channel posts. Why? Also, how do I stop it posting?**

Chats and channel messages use different permissions in Claude's Microsoft 365 connector. Revoking `Chat.Read`, `Chat.ReadBasic`, `ChatMember.Read` and `ChatMessage.Read` in the Microsoft Entra Admin Center blocks reading Teams chats, but channel messages stay readable unless you also revoke `ChannelMessage.Read.All`.

Sending is a separate set. To block Claude from sending Teams messages, revoke `ChatMessage.Send`, `ChannelMessage.Send` and `Chat.Create`. These revocations apply to work or school accounts in your Entra tenant.